**Finding information and getting tasks done through Claude**

A user may want information found in their apps, a task carried out when they ask for it, or an Applet created or updated for them. One Claude marketplace listing covers all three, stating that "Claude can search your apps for info, execute tasks on demand, and create or update Applets for you." The statement describes Claude connected to IFTTT, and the Applets in question are IFTTT Applets.